Diego, a data analyst, has an old script that sends its Google requests to `www.googleapis.com`. He wants a Claude session to run the same requests, and he asks the administrator to permit that single address.

The company's sessions call Google Cloud through Claude Code's self-hosted Agent Proxy, with an entry whose `identity` is `gcp_access_token`. Such calls run as the proxy's own cloud identity, and the entry's `allowed_hosts` field names the hosts they may reach.

One address looks like a narrow request, but `www.googleapis.com` is a shared host that serves several Google APIs. Shared hosts must be kept out of the `allowed_hosts` of any `gcp_access_token` or `aws_credentials` entry. This holds even when the `SELF_HOSTED_AGENT_PROXY_BLOCK_DANGEROUS_CLOUD_CALLS` environment variable is set, because its blocks are best effort. The administrator explains this to Diego and leaves the host off the list.